**Q: Added `app_mentions:read` to my Slack app for the Claude Managed Agents bridge. That's enough to get mentions delivered, yes?**

A: No. Adding `app_mentions:read` under **OAuth & Permissions → Bot Token Scopes** gives the app permission to see mentions, but it doesn't make Slack send them. Delivery is configured on a second page. Open **Event Subscriptions**, toggle it **On**, set the Request URL, and add `app_mention` under "Subscribe to bot events." The setup notes for the Slack bridge in Anthropic's claude-quickstarts repository warn that missing this second page gives you zero deliveries, with no error shown anywhere to point at the cause.